**Q: At what point does Claude get to approve a change itself, and who decides?**

The team decides, by setting rules. In Anthropic's article "The path to an AI-native SDLC", this comes at the Run level of the Deploy stage, the maturity level where people set limits or policies. Claude Approvals (beta) uses rules and risk levels set by the team to determine who needs to approve each change and when Claude can approve it. Two other pieces belong to the same level. Teams use test impact analysis to choose which tests to run on each pull request, rather than running the same tests every time, and PR Steward (beta) works on review feedback and failed CI checks.